A museum's web technician installs a colleague's Claude Code plugin and runs its reporting command. The plugin folder's path fills in correctly, yet the command complains that it cannot find the report template it points to.

Its reference reads like this:

```markdown
Read template: @${CLAUDE_PLUGIN_ROOT}/templates/report.md
```

Here `${CLAUDE_PLUGIN_ROOT}` resolves to the absolute path of the plugin directory, and `@` pulls in a file. For "file not found" errors, the command-development reference in Anthropic's plugin-dev plugin advises three checks. First, the technician verifies that the file exists in the plugin directory. Second, he confirms that the path is correct relative to the plugin root, so `templates/report.md` must sit in a `templates` folder directly under that root. Third, he makes sure file permissions allow reading or, for a script, execution.